# Questions and answers about Claude Academy's course for scientists

**What is the course called, and what is it for?**
Its name is "AI Fluency for Scientists (beta)". It is a structured Claude Academy program on approaching your work in an AI-fluent way.

**How long does it take?**
About 3 hours, spread over 40 lessons. The lessons run from 2 to 7 minutes each.

**What do I do in a lesson?**
In most of them you complete a hands-on exercise in Claude.

**Will I earn a badge when I finish?**
No. This course has no completion badge.

**Which sections does it contain?**
There are six, in this order:

1. Lay the groundwork
2. Give AI the context and goals it needs
3. Build good habits for working with AI
4. Learn to work agentically
5. Find the edge of Claude's evolving capabilities
6. Set benchmarks for the progress that matters to you

**Why does the final section deal with benchmarks when models already have public scores?**
New models come out often, and their public scores say little about your own work. The section therefore teaches a repeatable way to measure whether AI is improving at the tasks you care about.

**What does a personal benchmark give me?**
A personal benchmark is your own set of tasks for testing a model. Once you have built it, you can tell in minutes whether a newly released model is better at your work. The section also has you decide in advance what you will do when AI does get better at those tasks.